# Three Chart Patterns Compared

The data-visualization skill in Anthropic's Data Analyst plugin includes Python patterns for heatmaps, small multiples (one panel per category) and interactive charts. They differ in library, preparation, sizing and output.

| | Heatmap | Small multiples | Interactive line |
|---|---|---|---|
| Library | seaborn on matplotlib | matplotlib | Plotly Express |
| Preparation | Pivot and sum | Compute rows and columns | None shown |
| Size | Fixed 10×8 | 5 per column, 4 per row | Not set |
| Saved as | `heatmap.png` | `small_multiples.png` | `interactive_chart.html` |

The heatmap reshapes the DataFrame `df` before drawing on the axis `ax`, with seaborn imported as `sns`:

```python
pivot = df.pivot_table(index='row_dim', columns='col_dim', values='metric', aggfunc='sum')
sns.heatmap(pivot, annot=True, fmt=',.0f', cmap='YlOrRd',
            linewidths=0.5, ax=ax, cbar_kws={'label': 'Metric Value'})
```

Small multiples derive their grid from `n_cats`, the number of categories. The grid never exceeds three columns, and every panel shares both axes (`plt` is `matplotlib.pyplot`):

```python
n_cols = min(3, n_cats)
n_rows = (n_cats + n_cols - 1) // n_cols
fig, axes = plt.subplots(n_rows, n_cols, figsize=(5*n_cols, 4*n_rows), sharex=True, sharey=True)
```

The interactive line chart passes column names directly, sets a unified hover mode and writes an HTML file:

```python
import plotly.express as px

fig = px.line(df, x='date', y='value', color='category',
              title='Interactive Metric Trend',
              labels={'value': 'Metric Value', 'date': 'Date'})
fig.update_layout(hovermode='x unified')
fig.write_html('interactive_chart.html')
```

A second Plotly pattern builds a scatter plot with `px.scatter`, using the `color`, `size` and `hover_data` arguments.

On shape, the skill's layout guidance separates two cases. A time series should be wider than it is tall, between 3:1 and 2:1, whereas a comparison chart can be squarer.